The release pipeline for a spreadsheet assistant publishes a new revision of an existing Claude skill on every merge and prunes old revisions. Its role was given `CreateSkill` and `DeleteSkill`, yet both steps are denied.

On Claude Platform on AWS, those two IAM actions apply to whole skills: `CreateSkill` authorizes `POST /v1/skills`, and `DeleteSkill` authorizes `DELETE /v1/skills/{id}`. Adding or removing a version needs a different action:

| Route | IAM action |
| --- | --- |
| `POST /v1/skills/{id}/versions` | `UpdateSkill` |
| `DELETE /v1/skills/{id}/versions/{version}` | `UpdateSkill` |

Granting `aws-external-anthropic:UpdateSkill` fixes the publish step and the prune step together. A pipeline that only manages versions can drop the other two actions. Because one action covers both routes, a role that may publish skill versions may also delete them.